A freelance language tutor has recorded herself speaking to the camera about common pronunciation mistakes. She would like to turn the recording into a finished video by describing what she wants in a conversation, and she also wants to be able to change the result afterward.

AI Producer by OpusClip fits that goal. It is a plugin listed in the Claude marketplace at claude.com/marketplace/plugins/ai-producer-by-opusclip, and its listing says that it is for creating "an editable talking-head video in chat." A talking-head video is one in which a person speaks to the camera, as the tutor does. Two words in that description match her needs: the video is made in chat, and it is editable. According to the listing, she uploads her footage, gives her directions in the chat, and then opens the AI Producer preview to refine or export the video.